**Q: I want a Claude Managed Agents session to read a spreadsheet plus our source code, then produce a report. How do things get in and out?**

The spreadsheet goes in through file handling, which consists of file upload, mount paths and session resources. Source code hosted on GitHub has a dedicated route: it comes in as a `github_repository` resource. That resource supports multi-repo mounting if the report draws on several repositories, and it supports token rotation. For the way out, a session's outputs can be listed and downloaded, so once the agent has written the report you list what the session produced and download the file that you need.